**Claude + SSO for a team. Possible? Docs?**

Yes, single sign-on (SSO) can be set up for a team that uses Claude. The Claude Help Center article to follow is "Set up single sign-on (SSO)", which belongs to the collection "Identity management (SSO, JIT, SCIM)". Before enabling it, review the companion article "Important considerations before enabling single sign-on (SSO) and JIT/SCIM provisioning" in the same collection. For guidance that is specific to the identity provider your team uses, that collection also has a sub-collection called "Setup by identity provider", which contains 5 articles.